There is no need to guess how long to back off after sending too many requests to Claude Managed Agents (beta), because the API states the wait in seconds. Applications built on the Anthropic SDK get the pause and the retry automatically. A client making raw HTTP calls has to handle it: on a `429` status carrying a `rate_limit_error`, it waits the stated number of seconds and then tries again. That number arrives in the `retry-after` response header.